A business that wants models from several AI providers would otherwise build a separate connection for each provider. One integration that reaches supported open and closed models removes that repeated work. The Claude Marketplace listing presents this capability under the heading "Access leading models" and attributes it to Ramp Router, an AI router powered by Claude.